# Troubleshooting Guide: Is This a Change from Claude Code 2.1.336?

Each entry matches a symptom to a change in version 2.1.336 of Anthropic's Claude Code.

**Voice dictation is unavailable in VS Code.** Check whether `CLAUDE_CODE_DISABLE_NONESSENTIAL_TRAFFIC` is set. Since 2.1.336, the extension does not offer dictation while it is.

**A cloud session is refused in VS Code.** The same variable can be the cause: with it set, cloud sessions can be refused once a chat has started. The changelog's advice is to open them on claude.ai/code.

**An older file is not visible in a long session on the web.** In Claude Code on the web, go to Outputs and press Show earlier files. The button looks for older files in long cloud and Remote Control sessions. Published artifacts now sit above files in Outputs.

**The second menu for a GitHub trigger is gone.** When you edit a scheduled task's GitHub trigger on the web, one repository menu now does the job. It puts the task's own repositories first and replaces the extra menu that could appear below it.

**Clicking a thinking block opens just one.** In the VS Code interface that the changelog calls the "new look", a click affects only the block clicked. Press Ctrl+O to open or close every thinking block.

**VoiceOver interrupts Claude's last reply.** Confirm that the extension is on 2.1.336. That version stopped "Ready for your input." from cutting off the last reply in the VoiceOver screen reader, and in the new look it stopped an agent's state from being said twice.